**What the person sees when the audit ends**

One line per subagent, each backed by its single strongest piece of evidence, is how a person first reviews the verdicts (the decisions on what happens to each agent) after an audit. Alongside that table, Claude points out which verdicts it has least confidence in, gives a count of the open questions that only an owner can answer, and says that they can be read in `PLAN.md`. All of this goes under Found in the check-in closing the audit step of Anthropic's single-agent-loop-kit, laid out as the skill's `SKILL.md` describes.